After rewriting the store description of a language-learning app, a growth marketer wants to know each week which search terms rose and which fell. A single snapshot cannot tell her that, because movement needs an earlier point to compare with.

The `keyword-tracking` skill in the AppFollow AI Toolkit plugin from the Claude marketplace tracks an app's keywords over time. A first full review sets a baseline of where the tracked keywords rank. Later check-ins compare against the skill's own tracking log, and each check-in takes two keyword-list reads. She starts this with the `/keyword-tracking` command, whose weekly check-ins tell her what moved. The same command lets her add or remove tracked keywords, so the list can change along with the terms she cares about.